Listing only the Access Transparency events, which record Anthropic personnel viewing your data, takes a signed HTTPS request on Claude Platform on AWS. Sign a `GET` with AWS credentials and include the header `anthropic-version: 2023-06-01`. Add the optional filter `activity_types%5B%5D=anthropic_access`, keeping the brackets encoded, since unencoded ones cause a signature mismatch. With `{region}` set to the region of one of your workspaces, the request goes to this Activity Feed URL:

```text
https://aws-external-anthropic.{region}.api.aws/v1/compliance/activities?activity_types%5B%5D=anthropic_access
```